Dust's prompt caching setup has three tiers. Globally shared instructions are cached for an hour, while workspace context and per-user context are cached on shorter windows. The agent platform arrived at this structure by working with Anthropic's Applied AI team. Its reason for the optimization was that longer agent runs, such as Deep Research workflows lasting ten minutes or more, had increased token consumption.